A team that maintains a shared client package for a construction firm's estimating tools maps each Claude API response onto its own slim object: the content, and little else. Fields that the team did not recognize were dropped, and the `input_transformations` array was one of them.

That array belongs to the caller. A library, proxy or gateway that relays Claude API responses should return `input_transformations` to whoever made the request. The guidance comes with preserved thinking, on models such as Claude Sonnet 5.5, where editing the system prompt, tools or an earlier message can invalidate later thinking and make a request fail the prefix check.

The team adds `input_transformations` to its response object and copies it across. The same mapping needs a second review: thinking blocks whose text is empty must be returned to the caller too.